**`toolChoice.mode: "required"` and its Gemini counterpart (MCP SEP-1577)**

`"required"` is a value of `toolChoice.mode`, the optional setting that SEP-1577 added to the Model Context Protocol (MCP) `sampling/createMessage` request; the other values are `"auto"` and `"none"`. The proposal noted that the Gemini API's function calling modes include an `ANY` value that should match `"required"`. The wording was "should match", not a guarantee of identical behaviour. SEP-1577 was created on 2025-09-30 and is Final, which makes it a historical record of the accepted design; the current MCP specification is the authority.